**Why can't my automation update one particular federation issuer when the others update fine?**

Check which rules depend on it. A federation issuer registers an OIDC identity provider for Claude Platform's Workload Identity Federation (WIF). An OAuth caller cannot update an issuer through the Admin API if the issuer backs a rule whose `oauth_scope` is something other than `workspace:developer` or `workspace:inference`, for instance `org:admin` or `workspace:manage_tunnels`.

The bootstrap rule, which lets a workload manage WIF itself, is one to look at. Consider registering a dedicated issuer just for that rule. The issuers behind your workspace-scoped rules then stay updatable with `POST /v1/organizations/federation_issuers/{issuer_id}`.